A Ruby project whose installed `anthropic` gem predates 2.0.0 is not sending its Claude API requests under API version `2026-10-21`. All Claude API requests use an API version, and the Anthropic Ruby SDK changes that version only across major releases. The release where the SDK first adopts `2026-10-21` is version 2.0.0, which makes it the upgrade target for a team that wants that API version.